Naomi is chief of staff at a small charity, and the trustees expect decisions to be written up in a familiar layout and tone. She would like Claude's draft to look like her earlier entries, and she has little time to check it line by line.

Two habits in Claude Cowork give her a better draft. The first is to drop an example that she likes into the working folder, the folder she has given Claude access to, so that Claude matches her structure and voice. Last quarter's best log entry serves well. The second is to add this to the prompt:

```
flag anything you're not confident about
```

The flags tell Naomi where to look first when she reviews the draft, for instance at an owner or a date that the thread left unclear.